**Using Vim keys in the Claude Code prompt**

Anyone who wants to edit prompts with Vim keybindings can do so in Claude Code, which includes a Vim-style editing mode for the prompt input. One way in is the `/config` command, under the Editor mode option, where choosing `normal` later switches the Vim keys off again. The other way is through `~/.claude/settings.json`, by giving the value `"vim"` to the setting `editorMode`.